Marisol administers a Claude apps gateway with Microsoft Foundry first and the Anthropic API as backup. Developers report sessions that sit silent for a very long time when Foundry stalls, and she wants the backup to take over sooner.

The setting to use is `timeouts.upstream_ttfb_ms` in `gateway.yaml`, which controls how long the gateway waits for a response to start. Its effect depends on the provider. For `provider: anthropic` upstreams it is the wait, with a default of 120 seconds. For every other provider, Foundry included, the gateway waits up to one hour.

On gateway v2.1.295 or later, setting `timeouts.upstream_ttfb_ms` shortens that hour for streaming requests. Non-streaming model requests to those providers wait up to one hour whether she sets it or not, so the change will not speed up failover for them.